**Q: Writing types for the `web_fetch` config in a Managed Agents response. Domain lists, token cap: names and nullability?**

Three optional fields cover those. `allowed_domains` and `blocked_domains` are each an optional array of strings. `max_content_tokens` is optional too, and when present it is an int32 number or null. Your types should let all three be missing and should accept null for `max_content_tokens`.

They sit beside `type: "web_fetch"`, `name: "web_fetch"`, `enabled`, `permission_policy` and `url_sources`. A fragment with illustrative values:

```json
{
  "type": "web_fetch",
  "name": "web_fetch",
  "allowed_domains": ["example.com"],
  "max_content_tokens": null
}
```

This config is part of the `agent_toolset_20260401` toolset in the agent returned by `POST /v1/agents`, a beta endpoint that requires `anthropic-beta: managed-agents-2026-04-01`.